Filling a vacancy at a nonprofit, starting with the open role and continuing through the new hire's first 90 days, is the subject of an example on Claude Academy. The position being filled is development associate, and the person responsible is an operations manager. In the Claude for nonprofits collection, this example is named "Hire and onboard a new team member with Claude".